**Q: Claude Code keeps flashing "Saved 2 memories" while we work, and I'm curious what it's writing down about my project. Can I see those notes?**

You can. That message refers to auto memory, the notes Claude writes for itself from your corrections and preferences. Run `/memory` inside a Claude Code session to open what has been saved.

Look for an option named **Open auto-memory folder**. If it shows up in the list, select it to reach the underlying markdown files. From there you can read each note, edit one that's wrong, or delete one that you don't want Claude to carry into later sessions.